A product manager opens Linear each morning to see who commented on her issues and what changed overnight. She wants a small script to pull that same inbox into a morning summary. The Linear GraphQL API reference in the `linear-api` skill of Anthropic's claude-tag-plugins repository points to `notifications(filter, first)`, which returns the authenticated user's inbox. For entries about issues, the `IssueNotification` type carries six fields: `type`, `readAt`, `snoozedUntilAt`, `issue`, `comment` and `actor`. Her script can read `issue`, `comment` and `actor` for the content of each entry, and `readAt` and `snoozedUntilAt` for its read and snooze state. The request is a `POST` to `https://api.linear.app/graphql`, and `first` sets the page size.